Self-hosted Managed Agents under Legacy ZDR is the single exception to a data handling rule on Claude Platform. ZDR stands for zero data retention. Outside that exception, ZDR eligibility does not extend to sessions where the agent answers messages while its tool calls are still running. Those sessions use async tools, a beta feature of Claude Managed Agents whose ZDR status is "Not eligible."